**Q: If I provision a skill for our Claude organization, will people have to find it and switch it on? And once it's on, are they stuck with it?**

Neither. On Claude Team and Enterprise plans, a skill that an owner provisions through Organization settings > Plugins & skills starts out enabled for everyone, so nobody has to turn it on. Each user can still toggle an individual skill off if they prefer not to use it. Provisioned skills are listed for users under Customize > Skills. The result is that the organization gets consistent, approved workflows by default, while each person keeps the ability to tailor their own experience.